**I wrote custom `instructions` for threshold compaction asking it to capture the model's earlier reasoning. Can it? And which model is doing the summarizing? Requests go to Claude Mythos 5.1.**

Claude Mythos 5.1 writes the summary, because the Claude API's threshold compaction uses the model named in the request.

It can't draw on the earlier `thinking` blocks, though. On models with preserved thinking, Claude Mythos 5.1 among them, threshold compaction with custom `instructions` summarizes without the earlier thinking, so a prompt asking it to recap that reasoning has nothing to read it from. Aim your instructions at the rest of the conversation. On-demand compaction (beta `compact-2026-09-04`) differs on both points: its summarizer always reads the earlier thinking, and the request can name another supported model.